**Q: I assumed all roles share one content type, so my C# helper returns a `List<ContentBlockParam>` for any message. On SDK v13 it fails for system messages. Why?**

That assumption no longer holds in version 13 of the Claude API C# SDK, the `Anthropic` package release for API version `2026-10-21`. System messages got a dedicated content class. `SystemMessageParamContent` accepts either a string or a list of `TextBlockParam`. Its beta counterpart, `BetaSystemMessageParamContent`, accepts either a string or a list of `SystemMessageContentBlock`.

Neither `List<ContentBlockParam>` nor `List<BetaContentBlockParam>` converts to the system content class any more. For system messages, have your helper produce a plain string, a list of `TextBlockParam`, or, in beta code, a list of `SystemMessageContentBlock`.